To get an answer from `claude-opus-5` that draws on the internet and carries citations, a Python developer adds one entry to the `tools` argument of `client.messages.create` in the Anthropic Python SDK. Anthropic performs the search, and the reply holds both the tool call and the cited text answer. That entry declares the web search server tool on Claude Platform:

```python
import anthropic

client = anthropic.Anthropic()

response = client.messages.create(
    model="claude-opus-5",
    max_tokens=1024,
    tools=[{"type": "web_search_20260209", "name": "web_search"}],
    messages=[{"role": "user", "content": "What is Anthropic's latest model release?"}],
)

for block in response.content:
    if block.type == "server_tool_use":
        print(f"Tool call: {block.name} — {block.input}")
    elif block.type == "text":
        print(block.text)
```